Where a session ran determines how many request budgets apply when it is read through the Compliance API. For a session from a user's machine, the parent organization's shared per-minute limit is the only budget that applies. For a session from the cloud, an additional per-parent-organization request budget is stacked on the shared one, and exhausting either produces a 429. The first case is served by the local session endpoints, the second by the remote session endpoints.